**We have 30 tag keys in Claude Enterprise, but my List Project Tag Keys response shows only 20. Did some disappear? And what should each entry contain?**

Twenty is the default ceiling. A List Project Tag Keys response in the Admin API (project tags are in beta) holds up to 20 tag keys unless you ask for more, and it lists only active ones. They arrive in a `data` array next to a `next_page` field, and each object has six fields: `type`, `id`, `key`, `allow_any_value`, `created_at` and `archived_at`.

```json
{
  "data": [
    {
      "type": "project_tag_key",
      "id": "tkey_011CApj74oBi3YEPAowfXi4W",
      "key": "cost_code",
      "allow_any_value": false,
      "created_at": "2026-11-06T18:02:00Z",
      "archived_at": null
    }
  ],
  "next_page": null
}
```